**Which model a subagent runs on**

To learn whether a subagent shares its parent's model, uses a specific one, or leaves the choice to Claude Code, a TypeScript Agent SDK application reads one optional string. The string `'inherit'` points to the parent's model. An alias or a model ID names the model directly. No value at all (`undefined`) means that Claude Code selects the model in the subagent model order. That string is the `model` field of `AgentInfo`, the type that describes subagents available to the Agent tool.

```typescript
function usesParentModel(agent: AgentInfo): boolean {
  return agent.model === 'inherit';
}
```